**`BetaManagedAgentsMemory` object (Amazon Bedrock, beta)**

`BetaManagedAgentsMemory` represents a text document at a path inside a memory store, and it is what the Claude API's beta Create a Memory endpoint on Amazon Bedrock returns. Its `type` is `"memory"`. The 200 response below uses placeholder values. Its `content` would be `null` under `view=basic`, the default of the `view` query parameter on create operations.

```json
{
  "id": "id",
  "content_sha256": "content_sha256",
  "content_size_bytes": 0,
  "created_at": "2019-12-27T18:11:19.117Z",
  "memory_store_id": "memory_store_id",
  "memory_version_id": "memory_version_id",
  "path": "path",
  "type": "memory",
  "updated_at": "2019-12-27T18:11:19.117Z",
  "content": "content"
}
```